**My manager wants a rundown of everything Claude can do through the API, not just chat. I keep finding scattered pages. Is there a single catalog anywhere?**

There is: the Claude Platform Features overview, which lets you browse all Claude capabilities in one place. Structured outputs, tools and context management are three of the entries, and the catalog contains more than those.

Two neighbouring resources answer different questions, so don't mix them up. The Models overview compares Claude models by capability and cost. The "Using the Messages API" guide teaches core patterns like system prompts, multi-turn conversations and stop reasons. If you plan to build as well as report, get comfortable with those Messages API basics first and then explore the Features overview.